**Walkthrough: planning a dependency-upgrade agent with Claude Managed Agents**

Suppose a shared library has a new version, and both a web service and a batch job depend on it. The aim is an agent that upgrades both. Here is how that job maps onto Claude Managed Agents features.

**Step 1: lay down the skeleton.** Start from the minimal end-to-end path, which goes from agent to environment to session to stream. Get those four steps working on a trivial task before adding anything specific to upgrades.

**Step 2: bring in the code.** Source code on GitHub arrives through the `github_repository` resource. The service and the batch job live in different repositories, which fits because the resource supports mounting several repositories. It supports token rotation as well, which matters if the upgrade agent will be reused over time.

**Step 3: choose tools.** Claude Managed Agents offers a built-in toolset and also accepts custom tool definitions. Check the built-in toolset against the job first. This team also has an internal lookup that lists approved library versions, and since that capability is their own, they describe it in a custom tool definition.

**Step 4: say what "done" means.** Claude Managed Agents lets a developer define outcomes, with evaluation hooks and configurable success criteria. For this agent, the team writes its goal as an outcome: both repositories use the new library version. The success criteria are where they spell out how that goal is judged.

**Step 5: run it.** Start a session and read the stream, as in step 1, now with repositories, tools and an outcome in place.